An engineering manager, Dara, wants her team to study Claude on AWS together, one topic per weekly meeting. To draw up the schedule she needs to know how the material is divided and which parts are largest.

The Claude Academy course "Claude with Amazon Bedrock" is organized into these modules:

| Module | Lessons |
|---|---|
| Course introduction | 1 |
| Working with the API | 9 |
| Prompt engineering | 6 |
| Tool use | 13 |
| Retrieval Augmented Generation | 10 |
| Model Context Protocol | 12 |
| Agents | 7 |

Tool use has the most lessons, at 13, followed by Model Context Protocol at 12, so Dara might give each of those two meetings. The single introductory lesson on the fundamentals could share a week with "Working with the API". The whole course is listed at 8 hours.